A solar installer's design agent lays out panels well but sometimes needs guidance in the middle of an odd roof. The developer plans to drop a "consultant" entry into the same list that holds the agent's helpers.

The consultant role in Claude Managed Agents (beta) is the advisor, a model that the agent consults mid-turn. On the `multiagent_20261001` type it does not go in that list. It is its own member of the `multiagent` block:

```python
multiagent={
    "type": "multiagent_20261001",
    "subagents": {"type": "enabled", "predefined_agents": [...]},
    "advisor": {"type": "enabled", "model": ...},
}
```

On this type the advisor is only the `advisor` member, never a `{"type": "advisor"}` entry in `subagents.predefined_agents`, which is the roster of agents to delegate to. Left out on create, `advisor` is disabled. Amazon Bedrock offers no advisor models and takes only the `coordinator` type.